`pickPrimarySkill`, in the example `zoom-general` router of the partner-built Zoom plugin (anthropics/knowledge-work-plugins), follows a fixed priority order once it has found no meeting or video SDK signal. Each line tests one boolean keyword signal on `s`, the first true signal decides the primary skill, and a query that matches nothing stays with `zoom-general`.

```ts
if (s.virtualAgent) return 'virtual-agent';
if (s.contactCenter) return 'contact-center';
if (s.zoomApps) return 'zoom-apps-sdk';
if (s.rtms) return 'zoom-rtms';
if (s.teamChat) return 'zoom-team-chat';
if (s.phone) return 'phone';
if (s.cobrowse) return 'zoom-cobrowse-sdk';
if (s.uiToolkit) return 'zoom-ui-toolkit';
if (s.preflight) return 'probe-sdk';
if (s.websockets) return 'zoom-websockets';
if (s.webhooks) return 'zoom-webhooks';
if (s.whiteboardMcp) return 'zoom-mcp/whiteboard';
if (s.mcp) return 'zoom-mcp';
if (s.restApi) return 'zoom-rest-api';
if (s.oauth) return 'zoom-oauth';

return 'zoom-general';
```